"Compliance Access Key" names an Enterprise Admin API key that carries Compliance API scopes and no others. An Enterprise Admin API key is the credential that programs use to manage and report on a Claude Enterprise organization, and its scopes determine what it allows. One step must come before creation: enable the Compliance API first. That prerequisite applies to any key that needs Compliance API scopes.